**Writing the retry wrapper for the Compliance API's Security posture endpoint. When do I honor `retry-after`, and when do I back off on my own schedule?**

Wait for `retry-after` in two cases:

- **429 `rate_limit_error`:** either the shared Compliance API rate limit or this endpoint's lower limit is used up, and `error.message` says which.
- **503 `overloaded_error` with `error.details.error_code` of `posture_evaluation_failed`:** the result could not be produced. Retry after the wait. If it recurs for one organization on later runs, contact Anthropic support once.

Use exponential backoff for a 503 that has no `error_code` and for a 504 `timeout_error`, both of which are temporary failures. Since 503 appears in both groups, your wrapper has to look at `error.details.error_code` before choosing.